**Worked example: moving a TRES organization to LIFO**

A user of the TRES Finance plugin for Claude Code asks, "Change the cost basis method to LIFO." The cost basis method determines how gains and losses are calculated, and it is an organization setting, one that applies to the entire org. The plugin's tres-settings-management skill has Claude handle such changes in six steps: read, show, warn, ask, execute, confirm.

1. **Read.** Claude queries the current value through the TRES MCP GraphQL API with `admin { organizationSettings { costBasisStrategy } }`. The same `admin` query also offers `orgName` (the organization's display name), `disabledPlatforms` (platforms whose collection is fully disabled) and `auth0Connections` (the available SSO login methods).
2. **Show.** The user sees the before and after values: "Current: FIFO → New: LIFO".
3. **Warn.** The skill supplies the wording: "Changing the cost basis method will trigger recalculation. This affects all historical gain/loss calculations."
4. **Ask.** Claude requests approval before running anything.
5. **Execute.** Once the user agrees, the mutation runs:

```graphql
mutation {
  setOrganizationSettings(
    costBasisStrategy: LIFO
  ) {
    organizationSettings {
      costBasisStrategy
    }
  }
}
```

6. **Confirm.** Claude shows the values the mutation returned.

Only one field appears in the call because `setOrganizationSettings` has patch semantics: included fields change and all other settings stay as they were. To see which other fields can be written, with their types and descriptions, Claude calls `introspect("setOrganizationSettings")`.